Developers on the Claude Platform who rely on structured outputs always matching their schema, or on thinking summaries arriving as a stream, are affected by two changes that Anthropic announced in its changelog. The schema match is no longer guaranteed, and the summaries are no longer streamed. The models concerned are Claude Opus 5.6 and Claude Sonnet 5.6 alike.